**There's a Beta badge on our tunnel. Does that change how I troubleshoot?**

*Our Primary Owner sent me a screenshot of a Claude Enterprise MCP tunnel with a Beta label, and I'm not even sure where that screen lives.*

It is the tunnel's page, which an Owner or Primary Owner opens from **Organization settings > Tunnels** in claude.ai (https://claude.ai/admin-settings/tunnels).

The badge marks a research preview tunnel. So does **Beta token**, and so does the absence of a **Connect tokens** section. For such a tunnel, check your release: the MCP tunnel troubleshooting steps apply only on release 3.0.0 or later. On anything earlier, follow the upgrade from research preview or contact your Anthropic account team.